A solar-panel layout service has a two-step plan. It begins roof designs on Claude Opus 5.6 under its own account, then exports each conversation, reasoning included, for installers to continue under their separate accounts. Some installers still use Claude Opus 5.5.

Both steps hit limits on thinking blocks, the parts of a response that hold the model's reasoning. Blocks produced by Claude Opus 5.6 or Claude Sonnet 5.6 don't carry to earlier models, so an installer on Claude Opus 5.5 cannot build on them. They also work only in the account that produced them or in an account linked to it, which rules out unrelated installer accounts whichever model they run.

To preserve the reasoning, continue the conversation in the originating or a linked account without stepping back to an earlier model. Otherwise, hand installers a written design summary to begin a fresh conversation.